**Scheduling replies in the inbox-manager skill**

The inbox-manager skill in Anthropic's Small Business plugin tells Claude to propose real times from the live calendar when drafting a scheduling reply for a business owner. Its example reads:

```
Hi Dana,
Thursday morning or Friday after 1 both work on my end. Which is easier?
Thanks, Ray
```

If no calendar is connected, Claude is to ask for the other person's availability instead of inventing slots. The skill explains that a slot that turns out to be taken costs a second exchange and an apology.